Verifying the geographic routing of Claude API usage is possible with the legacy Usage and Cost API. This cURL request limits a Claude Console organization's report to the `us` geo and groups it by model:

```bash
curl "https://api.anthropic.com/v1/organizations/usage_report/messages?\
starting_at=2026-02-01T00:00:00Z&\
ending_at=2026-02-08T00:00:00Z&\
inference_geos[]=us&\
group_by[]=model&\
bucket_width=1d" \
  -H "anthropic-version: 2026-10-21" \
  -H "x-api-key: $ANTHROPIC_ADMIN_KEY"
```

Besides `us`, the valid values are `global` and `not_available`. The data residency filter is `inference_geos[]`, and `group_by[]=inference_geo` breaks usage down by the same dimension.